# Review: a team onboarding note for Claude Code

A teammate drafted this note for engineers who use the Claude Code CLI in VS Code or Zed:

```text
1. /terminal-setup overwrites your existing Shift+Enter binding.
2. In Zed it replaces keymap.json, so your comments are lost.
3. If keymap.json did not change, the command printed nothing you can use.
4. Symlinked Zed keymaps are updated automatically.
5. Use /terminal-setup to make Enter add a line and Shift+Enter send.
```

**Line 1 is wrong.** `/terminal-setup` leaves existing bindings in place. A first run confirms with a message such as `Installed VSCode terminal Shift+Enter key binding`, while `VSCode terminal Shift+Enter key binding already configured` means that no change was made.

**Line 2 is wrong.** Zed's `keymap.json` is updated in place by merging. If it already has bindings and none is a Terminal `shift-enter`, Claude Code first saves a backup beside it, such as `keymap.json.1a2b3c4d.bak`, and then adds the Shift+Enter binding. Other keybindings and comments survive.

**Line 3 misses the fallback.** When Claude Code can't read or parse the keymap, can't back it up, or can't verify the merged result, it leaves the file alone and prints the keybinding block. The note should tell people to add that block themselves.

**Line 4 is backwards.** With a symlinked keymap, the user adds the keybinding manually.

**Line 5 names the wrong tool.** Swapping Enter and Shift+Enter, or putting newline on another key, is done by mapping the `chat:newline` and `chat:submit` actions in the Claude Code keybindings file.